A Claude Enterprise user on a consumption seat who suddenly cannot use either Claude or Claude Code may have hit their spend limit. The block lasts until the next billing period begins or until an admin raises the limit. Owners can remove the cap by choosing the "unlimited" spend limit, with the caveat that the organization continues to be billed for everything consumed.